A memory system, in prompting for Claude Fable 5, is a place that the developer gives the model for writing notes. Claude Fable 5 records the lessons of a run there and consults them on later runs, and it performs particularly well under that arrangement. The storage does not have to be elaborate. A plain Markdown file that the model can write to and read back is enough to serve as the memory system.